**`diagnoseAudio` and `diagnoseVideo` compared**

The Zoom plugin in Anthropic's knowledge-work-plugins GitHub repository is partner-built and helps Claude plan, build and debug Zoom integrations. In its probe-sdk skill, the Diagnostic Page Pattern example makes two diagnostic calls with the Zoom Probe SDK. Both go through the single object created by `const prober = new Prober();` after `import { Prober } from "@zoom/probesdk";`.

| | Audio check | Video check |
|---|---|---|
| Method | `prober.diagnoseAudio` | `prober.diagnoseVideo` |
| Number of arguments | Three | Two |
| First argument | `{ audio: { deviceId: micId }, video: false }` | `{ video: { deviceId: cameraId } }` |
| Second argument | `{ audio: { deviceId: speakerId }, video: false }` | `{ rendererType: 2, target: videoCanvas }` |
| Third argument | `5000` | None |
| Result variable | `audioResult` | `videoResult` |

The audio check involves two devices, and their order in the example is microphone first and speaker second. Here `micId` and `speakerId` are the device IDs chosen for them. The video check involves one device, identified by `cameraId`, and spends its second argument on rendering: a `rendererType` of 2 and a `target` set to `videoCanvas`, the value that the caller supplied. Only the video call carries a configuration warning in the example's notes, which say that the target requirements for `rendererType` must match the renderer chosen.

A second note covers what happens after the checks: media streams should always be released once diagnostics are complete. The example supplies `cleanupStream(stream)` for this purpose. It first hands the stream to `prober.releaseMediaStream(stream)` and afterwards calls `prober.cleanup()`, using the same `prober` object that ran the two diagnoses.